# Design note: turning invoice images into JSON with Claude

**Goal.** A service receives pictures of invoices and passes structured records to an accounting program. This note maps each requirement to a Claude Platform feature and lists the cloud options for reaching Claude.

**Reading the invoice.** The uploads are images, so the service relies on vision, the feature through which Claude reads and analyzes images sent to it.

**Shaping the record.** The accounting program expects fixed fields such as vendor, date and total. We will describe them in a JSON schema and use structured outputs, which makes Claude's response conform to the schema we give.

**Managing token use.** Effort is the control for how many tokens Claude spends on a response. It exchanges thoroughness for token efficiency, so we will test the extraction on sample invoices before settling how to use it.

**Where Claude is accessed.** The company has accounts on three clouds and wants to keep its existing account and billing. Four offerings allow that:

- Amazon Bedrock is run by AWS and sits inside the AWS security boundary.
- Claude Platform on AWS has Anthropic as its operator, with charges going through AWS Marketplace.
- Claude Models on Google Cloud is operated by either Anthropic or Google, and Google Cloud handles the billing.
- Microsoft Foundry provides Azure-native endpoints, with billing through the Azure Marketplace.

**Open item.** Before choosing among the four, the team still has to confirm that the chosen offering supports each feature named in this design.